Ninety to 95% of what the team needed came back after a four-hour autonomous run, which followed roughly an hour of questions back and forth. The task was a rebuild of the Base44 system prompt, work once limited to the company's most senior engineers, and A/B testing infrastructure let the team measure and ship the changes the same afternoon. Anthropic's July 2026 customer story credits that run to Claude Fable 5.